Some nonprofit work with Claude is valid yet carries higher stakes, and typically it concerns one team or a handful of people. For such cases, Claude Academy's example AI use policy has staff go to the policy owner before they begin. The conversation produces guardrails that both sides agree on, plus a written record of the decision that spares later colleagues from repeating the request. The example text tells staff that most asks end in "yes, and here's how." The policy labels this route "Ask first."